An account director at a small agency juggles a dozen clients, each with its own ad accounts, and some sell in more than one marketplace. Monthly reports for all of them swallow days. The listing for the Adspirer plugin on the Claude marketplace says it is built for agencies and in-house teams alike. It describes multi-account and multi-marketplace management, client reporting across an agency's whole book of clients, and switching between brands in conversation. The plugin's tools include `switch_primary_account`. In practice, per the listing, she can work on one client's campaigns, move to another brand within the conversation, and produce reporting that spans every client she manages.